**The optional EFS key as an off switch**

The optional EFS key is a Cloud KMS encryption key that a platform can create when it offers Enterprise Frontier Safeguards (EFS, beta) on Claude models on Google Cloud. Disabling it cuts off access to the records, which are the encrypted copies of prompts and responses in the platform's bucket. The switch has a cost and a limit. The cost is that disabling the key also stops end customers' requests. The limit is that Safety Cases and the readable text copies of flagged prompts and responses fall outside the key, since they use the bucket's own encryption.